Ten minutes before a team meeting, a solutions engineer needs a ticketing demo running on his laptop and has to know which address to open. In the anthropics/commerce-agents repository, one script starts the entertainment demo, ACME Tickets, and a flag chooses which web app comes up beside the API:

```bash
python scripts/run_demo.py entertainment               # API :8003 + storefront :3003
python scripts/run_demo.py entertainment --merchant     # API :8003 + portal :3103
python scripts/run_demo.py entertainment --all          # both web apps over one API
```

With no flag, he gets the API on port 8003 and the fan-facing storefront on port 3003. Adding `--merchant` starts the API with the merchant portal on port 3103 instead of the storefront. For the meeting he wants to release seats in the portal and then show them in the storefront, so `--all` fits, because it runs both web apps over one API.